# Review comments on a proposal for a repository review bot

The proposal describes a bot that reviews a repository on a schedule, uses the team's skills and verifies a weekly report. These comments compare it with three Claude Cookbook recipes.

**Comment 1, on "every run starts from nothing and has write access."** A closer model is "Build a scheduled repository reviewer" (August 2026), built on the Claude Agent SDK. Its agent is read-only and runs on a schedule, and it resumes its session from one review to the next.

**Comment 2, on "the review is free-form text."** In that same Agent SDK recipe, the agent returns verdicts validated against a schema, and each verdict links its review to the one before. The proposal should specify a schema and that link.

**Comment 3, on "skills are picked up as in the July recipe."** Be careful about the product. "Skills: pick up a repo's .claude/skills automatically" (July 2026) concerns Claude Managed Agents. There, mounting a GitHub repository means the `.claude/skills` directory at the repository root is discovered when the session starts and injected into the agent. A request that matches a skill description triggers the read-then-follow protocol. The proposal keeps its skills in a subfolder, while that recipe describes the root directory, and it should say which of the two products it targets.

**Comment 4, on "one agent rereads the report for errors."** See "Orchestrate subagents at scale with dynamic workflows" (July 2026). It triggers a dynamic workflow from the Agent SDK in which verifier and skeptic subagents work in parallel, checking a report against its source documents.